A university library's catalog assistant uses a Claude Enterprise MCP tunnel on Docker Compose, set up with the library's own certificate authority (CA). Told to rerun setup, the developer worries that it will overwrite that CA, and he has no setup token on hand.

Neither is an obstacle. The setup component writes its CA and the proxy's server certificate to `data/`, and it keeps a CA that it finds there. For that reason he leaves `data/` in place before running it.

When setup needs no token, as with your own CA, one command from the deployment directory is enough:

```bash
docker compose run --rm -T setup
```

He runs it on the first host only, since on an added host setup can add a second CA to the tunnel. If setup needs a token, or he got a new setup token, a longer command that prompts for the token applies instead.